The address `mcp.oxylabs.io` is the destination of a connection bundled in a Claude marketplace plugin from Oxylabs. Alongside that connection, the plugin ships two components, `oxylabs-web-api` and `oxylabs-web-research`. Both the connection and the plugin that contains all three items go by the name Oxylabs Web API.